To keep requests lean, the developer of a choir's concert-program generator sends no tools at all to `claude-sonnet-5-6`. Now the director wants each program delivered as a Word file, and the developer intends to add only Anthropic's ready-made Word helper to the request.

That helper is the pre-built Agent Skill with the `skill_id` `docx`, and naming it is not enough. Using any Agent Skill through the Claude API requires the code execution tool. A Skill is a directory of instructions and files that Claude works with through bash, and the container holding that directory belongs to the code execution tool.

The Messages API request needs two additions: the code execution tool, and a `container.skills` entry giving the Skill's `type` and `skill_id`. The same prerequisite would apply if the choir later uploaded a custom Skill for its program-note style through `/v1/skills`.